# Code review: exception handling around `query()` in the Python Agent SDK

The submitted change runs a one-off task and prints one message for every failure:

```python
try:
    async for message in query(prompt="Create a Python web server"):
        print(message)
except ClaudeSDKError:
    print("Something went wrong")
```

**Comment 1: the base class is a sound fallback.** `ClaudeSDKError` derives from `Exception` and sits at the root of every error the SDK defines, so this clause catches them all. It also hides differences that the user can act on.

**Comment 2: separate a missing CLI.** If the Claude Code CLI isn't installed or can't be found, the SDK raises `CLINotFoundError`. It subclasses `CLIConnectionError`, the error for a failed connection to Claude Code. Its constructor accepts `message`, defaulting to `"Claude Code not found"`, and an optional `cli_path` naming the path that wasn't found.

**Comment 3: separate error results.** A single-shot `query()` that finishes with an error result, such as a turn-limit error, raises `ResultError`. That class requires Python Agent SDK 0.2.140 or later and subclasses `ProcessError`.

Suggested revision, with imports left out and the body meant for an `async def`:

```python
try:
    async for message in query(prompt="Create a Python web server"):
        print(message)
except CLINotFoundError as e:
    print(f"Claude Code CLI is missing: {e}")
except ResultError as e:
    print(f"Run ended with an error result: {e.terminal_reason}")
except ClaudeSDKError as e:
    print(f"SDK error: {e}")
```

**Comment 4: keep this order.** Python uses the first matching clause, so `ClaudeSDKError` goes last. If a `CLIConnectionError` clause is added later, it belongs below `CLINotFoundError`.